**I assumed a refused upload sits in quarantine somewhere and the file check logs its name so I can look it up. Is that how Inference hooks handle files?**

Neither part holds. For Claude Enterprise organizations using file checks, the beta part of Inference hooks that covers some uploads on claude.ai, an upload that the check refuses isn't stored.

The check doesn't retain what it examined either. Once your AI security server has returned its allow or deny verdict, the file check keeps no copy of the file or of its file frame, the payload that carried the file's details to your server. The file check's own records hold no file name, no label and no content.